**Design note: a sales dashboard as a full screen MCP App**

We are building an MCP App, an interactive interface that runs inside a Claude conversation, to explore quarterly sales. Full screen mode is the target placement because it provides an immersive interface for complex interactions. Dashboards and data visualizations fit it, as do detailed analysis tools, document editing, content that rewards focused attention, and rich tasks that need more room than inline display allows.

*Entry and exit.* Our app supplies its own fullscreen button. We don't draw a close control, since a close button appears in Claude's native header bar. On web and desktop, where the side panel is available, Claude also places its own expand button above an inline app that supports `fullscreen`, so users may have two ways in.

*The composer.* Claude's conversation composer, the box where users type messages, can remain on screen in full screen mode. Users keep talking to the dashboard through Claude, asking for a different region or time range, and our UX has to work alongside that composer.

*Detail views.* Floating panels are ruled out in full screen. Region breakdowns go in a collapsible sidebar, chart types sit in tabs, and the transaction table uses pagination.

*Phones.* On mobile the app covers the whole screen, with the chat input and navigation bar overlaid on top of it. Filters and other critical controls stay inside the safe area. We use the full viewport width and support both portrait and landscape, since wide charts make landscape worthwhile here.